Tearing down a Zoom Meeting SDK Custom UI app on Windows follows a fixed three-stage sequence, according to the example in the partner-built Zoom plugin in anthropics/knowledge-work-plugins. Video elements go first, through `pVideoContainer->DestroyAllVideoElement()`. The video container follows, through `pCustomUIMgr->DestroyVideoContainer(pVideoContainer)`. The Custom UI manager is released after both, through `DestroyCustomizedUIMgr(pCustomUIMgr)`. The example records this rule among its key gotchas under the label "Destroy order matters".